Sales, engineering and finance are three sample role-based bundles of Agent Skills, where a bundle is a set of Skills grouped for one organizational role. Their contents are:

- **Sales team:** CRM operations, pipeline reporting and proposal generation.
- **Engineering:** code review, deployment workflows and incident response.
- **Finance:** report generation, data validation and audit preparation.

These are illustrations for enterprises deploying Skills at scale. In each case the bundle holds only Skills relevant to the daily workflows of that role.